Delete chat is still required for a chat whose cloud session was removed by Delete project. The case arises in Claude Enterprise when a classic project, which bundles chats, was upgraded to the new projects experience and the new project is then deleted through the Compliance API. The chat stays, and Get chat messages continues to return its messages. It can, however, stop taking new messages and lose content that only its session held. To remove the chat permanently, with the `delete:compliance_user_data` scope:

```
DELETE /v1/compliance/apps/chats/{claude_chat_id}
```